A team lead notices that a machine identity in her Anthropic organization has changed since last week, and she wants to find out who touched it. The Anthropic Terraform provider's `anthropic_service_account` data source records the responsible actor for three events in the life of a service account, a named non-human identity within the caller's organization. `created_by_actor_id` identifies the actor that created the account, `updated_by_actor_id` identifies the actor that last updated it, and `archived_by_actor_id` identifies the actor that archived it. Each is a read-only String that holds a tagged ID, with the tag `user_` or `svac_`. For her question, `updated_by_actor_id` is the attribute to read. It names only the actor behind the most recent update, and `updated_at` tells her when that update happened.